`ant profile` is the command group for working directly with profile state in the Claude Platform `ant` CLI, which files every sign-in under a named profile. Two subcommands inspect that state, `list` and `get`, while `set` changes it.

```bash
ant profile list
ant profile get --profile other-ws
ant profile set workspace_id wrkspc_01... --profile other-ws
```

The last line updates the config only, and a token for the new workspace requires another `ant auth login` under `other-ws`.